**Q: I remember the Brand Voice plugin having a separate "warm" setting for things like delivering bad news. Is that real?**

Yes. In the tone model of Brand Voice, the Tribe AI plugin for Claude Cowork, energy means how much enthusiasm, urgency or dynamism content conveys, and it has four levels:

- **High:** active verbs and short sentences, for product launches, cold outreach hooks and social media.
- **Medium:** a steady pace, for discovery content, follow-ups and case studies.
- **Warm:** empathetic and supportive, for customer success, objection handling and bad news.
- **Low:** measured and deliberate, for legal language, policy docs and sensitive topics.

Bad news falls under Warm, while sensitive topics are listed under Low.